If a value in a message's envelope disagrees with the matching field in its body, MCP revision 2026-07-28 treats the body as the source of truth, and the transport binding's own rules determine how the mismatch is rejected. Such a conflict can arise because the Model Context Protocol lets a binding optionally (MAY) duplicate selected body fields outside the body. This practice is called mirroring body fields into envelope metadata.